**One SDK call, several charges?**

*With automatic resuming for Resumable Messages, my code made a single streaming call and got a single response. Why would usage reflect more than one request?*

The single response is something the SDK assembles. When a turn pauses, the Anthropic SDK's auto-resume helper sends further requests with the resumption token, then returns the output of all of them as one response. Its stream also skips output that came before a pause, so the text flows on without repeats. Underneath, those remain separate requests, and the Claude API bills each one. The per-turn limit you pass to the helper caps how many resuming requests a turn can make. Resumable Messages are in beta.